# Worked Example: Trying a Local Copy of the Anthropic SDK for Go in an Application

Suppose a developer has a Go application that calls the Claude API through the Anthropic SDK for Go. She also has a local copy of the anthropics/anthropic-sdk-go repository, and she wants her application to use that copy. The commands she needs are in the repository's CONTRIBUTING.md.

Inside the SDK repository, she begins with setup. Running `./scripts/bootstrap` followed by `./scripts/lint` installs every required dependency and builds the SDK. Installing Go 1.25+ manually is also an option.

```sh
$ ./scripts/bootstrap
$ ./scripts/lint
```

Next she checks the copy with its tests. Since most of them require a mock server set up against the OpenAPI spec, she deals with that first. The mock server is steady (github.com/dgellow/steady), and `./scripts/mock` sets it up.

```sh
$ ./scripts/mock
```

With the mock server in place, she runs the tests:

```sh
$ ./scripts/test
```

She then moves to her application's project. Its `go.mod` file needs a replace directive so that the SDK's module path refers to her local source. One command adds it, with `/path/to/anthropic-sdk-go` standing for the directory that holds her copy:

```sh
$ go mod edit -replace github.com/anthropics/anthropic-sdk-go/v2=/path/to/anthropic-sdk-go
```